Suppose a sports app has to report last night's scores along with the web pages that the numbers came from. Training data can't supply those scores, because it stops at the model's knowledge cutoff. On Claude Platform, live retrieval with cited sources is the job of the web search tool. Its status is stable, it reaches real-time content on the web, and a response from a supported model such as Claude Sonnet 5.6 includes citations for the search results it drew on.